**A sample `issuer_url` value for a federation issuer**

The URL `https://token.actions.githubusercontent.com` illustrates what the `issuer_url` field of a federation issuer can hold on the Claude API. It appears in the sample output of the beta List Federation Issuers endpoint, `GET /v1/organizations/federation_issuers`, which lists the federation issuers in an organization. The issuer with that URL has the `type` `"federation_issuer"`, the `id` `fdis_01SDCCSbTxrXDpWc1phhtcfK`, and the `name` `github-actions`.